Darius, a student building a screen-replay viewer, draws markers where each recorded action took place, but they land in mirrored spots. He suspects he has the order or the origin of the two numbers wrong. In the computer toolset of the Claude Messages API, the `coordinate` field used by actions such as `scroll` and `mouse_move` is an array of exactly two numbers, (x, y), with `minItems: 2` and `maxItems: 2`. The first is pixels from the left edge, and the second is pixels from the top edge.

```json
{ "coordinate": [640, 120] }
```

That point is 640 pixels from the left and 120 pixels down from the top. His viewer must also allow for a missing value: `coordinate` is optional for `scroll`, while for `mouse_move` it is not marked optional.